**Why an intermediate-signed certificate does not fit an MCP tunnel**

A PKI that issues certificates through an intermediate needs care with Claude Platform MCP tunnels (research preview), because the signer has to be the very CA (certificate authority) registered on the tunnel. The signed certificate also needs an `AuthorityKeyIdentifier` equal to that CA's `SubjectKeyIdentifier`. `ExtendedKeyUsage` can be left out, but once it is included, `serverAuth` has to be among its values. These rules govern the server certificate, which the proxy presents during inner TLS.